Cortellis Regulatory Intelligence is a connector by Insira that appears in the Claude marketplace on claude.com. Its listing carries the tagline "Trusted Regulatory Answers, by Insira". The connector links Claude to Insira's global regulatory content, and the listing says it is designed for life sciences and regulatory teams.